**Configuration note: a model allowlist for a service that uses the Claude bash tool**

A service lets its operators pick the Claude model per job, and every job includes the bash tool, through which Claude asks the service to run shell commands. To catch a bad choice before a Messages API request goes out, the service checks the model ID against those that support the tool. The Python set below groups them by family.

```python
BASH_TOOL_MODELS = {
    # Fable
    "claude-fable-5-2", "claude-fable-5-1", "claude-fable-5",
    # Mythos
    "claude-mythos-5-2", "claude-mythos-5-1", "claude-mythos-5",
    "claude-mythos-preview",
    # Opus
    "claude-opus-5-6", "claude-opus-5-5", "claude-opus-5",
    "claude-opus-4-8", "claude-opus-4-7", "claude-opus-4-6",
    "claude-opus-4-5-20251101",
    # Sonnet
    "claude-sonnet-5-6", "claude-sonnet-5-5", "claude-sonnet-5",
    "claude-sonnet-4-6",
    # Haiku
    "claude-haiku-5-5", "claude-haiku-4-5-20251001",
}

BASH_TOOL = {"type": "bash_20250124", "name": "bash"}
```

Two IDs carry a date suffix, `claude-opus-4-5-20251101` and `claude-haiku-4-5-20251001`, and the set keeps them in full.

A single `BASH_TOOL` constant serves every job. It holds the two required fields, `type` and `name`, and operators get no setting for either one: `name` has to be `bash`. The constant has no `input_schema`, because Claude's model already contains the bash tool's schema and a request can't change it.

The allowlist answers only whether a model supports the tool. Data retention is a separate matter. The bash tool is a client-side tool that runs in the developer's environment and is eligible for zero data retention (ZDR), but restrictions apply to Covered Models. Membership in `BASH_TOOL_MODELS` therefore says nothing about whether such a restriction affects a given model.